Four tools, all prefixed `ZohoMCP_`, make up the tool list of a Claude marketplace connector aimed at small-business sales and customer management. They are `ZohoMCP_listTools`, `ZohoMCP_getSchema`, `ZohoMCP_getFeatures` and `ZohoMCP_executeTool`. The connector that exposes them is Bigin by Zoho CRM, which its listing also calls the Zoho Bigin connector.